**Retaining the advisor in a Claude Code cloud environment**

Developers who work in Claude Code cloud sessions and want to keep consulting the deprecated advisor model past January 2027 make the change in their cloud environment's variables, followed by starting a new session. Where the environment is shared, the step is to request the addition from an Owner of the organization. In both cases the entry, supported from Claude Code v2.1.353 onward, is this variable set to `1`:

```
CLAUDE_CODE_ENABLE_DEPRECATED_ADVISOR=1
```